# Design note: session handling for a single-user coding assistant

**Context.** The assistant is a command-line tool built on the Claude Agent SDK. One developer runs it in a project directory and holds one conversation at a time. A session here means the conversation history that the SDK accumulates and stores on disk.

**Why sessions matter to us.** When the tool returns to a session, the agent keeps everything from before: the files it read, the analysis it performed and the decisions it reached. That supports follow-up questions during a run and recovery if the tool is interrupted, and it leaves room to branch into another approach.

**Within one process.** The Python build will use `ClaudeSDKClient`, which tracks the session across calls without our code touching an ID. We will open it as an async context manager so that connection setup and teardown are handled for us. Calling `connect()` and `disconnect()` by hand is the supported alternative if the structure later calls for it. A TypeScript build would get the same tracking by passing `continue: true` to `query()`.

**After a restart.** On relaunch, the tool sets `continue_conversation=True` in Python, or `continue: true` in TypeScript. The SDK then resumes the most recent session in the directory with no ID supplied.

**Why continue rather than resume.** Both options reopen an existing session and extend it. Continue finds the newest session in the current directory and asks us to track nothing, which matches an app that runs one conversation at a time. Resume needs a specific session ID that we would have to record.

**When to revisit.** If we add a history picker for older conversations, continue will no longer suffice and we will store session IDs for `resume`.